A museum's ticketing team asked for read-only access when linking Claude to its booking service. In testing, Claude turned out to be able to edit a reservation anyway.

The connection uses an `oauth2_jwt_bearer` credential on a Claude Tag Bundle, added through the Claude Tag API (beta, Claude Enterprise organizations only). With this type, Claude Tag signs a JSON Web Token (JWT) and exchanges it for an access token. The optional `scope` field becomes the JWT's `scope` claim, and it travels nowhere else in the exchange.

A service that doesn't read the scope from the JWT can therefore issue a token with more access than the team requested, or with less. The team should find out whether the booking service reads that claim, and limit what the secret can do at the service itself.